Sometimes an outreach email has nothing to hang on: there is no signal about the prospect, no connection to them, and no specific detail to mention. When that hook is genuinely missing, Claude is instructed not to invent one. The prescribed response is a shorter, honestly cold message, handed over with a statement to the business owner that it is cold. This rule comes from the Slop Test, a reference file belonging to the outreach-composer skill of Anthropic's Small Business plugin in the knowledge-work-plugins repository.